A community choir's librarian has the season's program notes as a PDF and wants singers to ask Claude about the pieces. Her nephew, writing the backend in Python, needs the call that stores the PDF once and gives him a handle to reuse.

That call is `client.files.upload` in the Python SDK, part of the Claude Files API. Its `file` argument is a tuple of three items: the filename, the file opened in binary mode (`"rb"`), and the MIME type. With `client` as the SDK client:

```python
uploaded = client.files.upload(
    file=("program.pdf", open("/path/to/program.pdf", "rb"), "application/pdf"),
)
file_id = uploaded.id
print(file_id)
```

The returned object's `id` attribute is the value that later Messages requests pass as `file_id`. He saves it on the server, since file IDs are server-side references that should never be accepted from end users.